For a month Sofia, a robotics researcher, has been polishing a private document about a change to the Model Context Protocol (MCP), planning to show it only when it is complete. The MCP process puts conversation earlier. Protocol changes go through a Specification Enhancement Proposal (SEP), and the idea is raised with the working group that covers the area, either in its channel or at a meeting, before the SEP is drafted. The SEP pull request must link to that discussion, so Sofia saves the link. Suppose she finds that her area belongs to an interest group instead of a working group. In that case the interest group can start a working group through the forming-a-group process, and the new working group is the one that sponsors the SEP.